### The setting that loosens MCP sign-in in Claude Code

An older handshake with Model Context Protocol (MCP) servers, paired with weaker checks at sign-in, is what Claude Code calls compatibility mode for its v2 MCP client runtime. Running this way has two risks. Credentials may travel over the network without encryption, and an authorization server mix-up attack may not stop a sign-in from finishing. On v2.1.323 and newer releases, Claude Code enters this mode when it is launched with the environment variable `MCP_SDK_GENERATION=v1`. As soon as the servers connect properly without that variable, take it out.